`InvokeRequired` is the check that a WinForms consumer makes when it handles the C++/CLI wrapper's `VideoFrameReceived` event in the Zoom plugin's UI Integration Guide for Zoom Video SDK Windows (Anthropic's knowledge-work-plugins repository). When the property is true, the handler passes the image assignment to `BeginInvoke`. When it is false, the handler assigns the frame to the picture box directly.

```csharp
wrapper.VideoFrameReceived += (sender, e) => {
    if (InvokeRequired) {
        BeginInvoke(new Action(() => pictureBox.Image = e.Frame));
    } else {
        pictureBox.Image = e.Frame;
    }
};
```